**Same status, same type: how can code tell "out of monthly budget" from "slow down" on the Claude API?**

It depends on which API answered. Hitting a rate limit and reaching your monthly spend cap both produce a 429 with type `rate_limit_error`. On the Messages API, the spend-cap response adds an error code, so test whether `error.details.error_code` equals `enforced_spend_limit_reached`:

```json
{
  "type": "error",
  "error": {
    "type": "rate_limit_error",
    "message": "You have reached your API usage limits: ...",
    "details": { "error_code": "enforced_spend_limit_reached" }
  },
  "request_id": "req_018EeWyXxfu5pfWkrYcMdjWG"
}
```

Other APIs that return this 429, Claude Managed Agents among them, leave the code out. There the `message` text is the only difference between the two causes, and you shouldn't match on it in code. Limit your retries after a 429 instead.